Sessions in Claude Managed Agents hold state, and each session's transcript is kept until the developer deletes it. Memory stores, the beta feature that carries information such as user preferences and project conventions from one session to the next, have the zero data retention (ZDR) status "Not eligible." That status has a single carve-out: self-hosted Managed Agents under Legacy ZDR. Any deployment outside that combination falls outside ZDR.